`advisor_message` entries appear in `usage.iterations` on the Claude API and are priced at the advisor model's rates. They come from the advisor tool, a beta feature that lets the executor model running a task consult another model on hard decisions. With that tool enabled, or with compaction enabled, certain tokens are reported only in `usage.iterations` and are absent from the top-level `usage` totals. The correct cost for such a request is therefore the sum taken over `usage.iterations`.